The Anthropic Console prompt improver, announced by Anthropic on October 14, 2024, uses Claude to strengthen an existing prompt through five methods. In Anthropic's order, they are chain-of-thought reasoning, example standardization, example enrichment, rewriting, and prefill addition. Two of the five, example standardization and example enrichment, work on the examples that come with the prompt.